**The Zoom Phone Smart Embed CRM Integration Guide: Skills and Architecture**

Anthropic's knowledge-work-plugins repository on GitHub contains a partner-built Zoom plugin, a Claude plugin for planning, building, and debugging Zoom integrations. Among its use-case guides is one titled "Zoom Phone Smart Embed CRM Integration." A CRM, or customer relationship management system, holds the account and contact records that a business works from, and the guide describes how to build communication workflows around such a system. Three ingredients are combined to do this: Zoom Phone Smart Embed, Zoom Phone APIs authenticated through OAuth, and the ingestion of webhooks and events.

The plugin organizes its material into skills, which live under its `skills/` directory. For this integration the guide lists four of them as needed. The `phone` skill is marked as primary, and it is joined by `zoom-oauth`, `zoom-rest-api`, and `zoom-webhooks`.

The core architecture is laid out as five numbered steps:

1. Users and admins are authenticated with OAuth.
2. Zoom Phone is embedded in the side panel of the CRM.
3. Smart Embed events are captured and correlated to CRM records.
4. Call history and call element details are fetched from the Phone APIs.
5. Call outcomes, notes, and follow-up tasks are stored.

Call information reaches the integration by two routes in this sequence. Step three takes in the events that Smart Embed produces and ties them to records in the CRM, while step four asks the Phone APIs for call history and call element details. The sequence opens with authentication and closes with storage.